Halfway through editing a cookbook manuscript, Mei's writing tool sometimes moves the session to a different model. She wants the incoming model to get a short note saying that a handover happened and that the house style still applies.

A `PostModelSwitch` hook in the TypeScript Claude Agent SDK handles this. It fires after the session's model changes, and its input includes `from_model` and `to_model`. The `additionalContext` string in its `hookSpecificOutput` reaches the model with the next request that the new model serves. In this example, `input` is the hook's `PostModelSwitchHookInput`:

```typescript
return {
  hookSpecificOutput: {
    hookEventName: "PostModelSwitch",
    additionalContext: `Taking over from ${input.from_model}. Keep metric measurements.`,
  },
};
```

`additionalContext` is optional and is the only field this variant has besides `hookEventName`. Allowing or cancelling a switch belongs to the separate `PreModelSwitch` hook.